# Managed settings and permission precedence in Claude Code

Claude Code reads permission rules, which allow an action, deny it or require approval for it, from several places. User settings, project settings and command line arguments all contribute. An organization that needs centralized control adds one more layer: managed settings, which administrators deploy and which rank above both user and project settings. The ranking is not absolute, because a developer can still change or add to some values. Settings delivered as server-managed settings are a client-side control, and there are cases in which a session doesn't apply them.

By default the layers are merged. Claude Code combines the rules from every settings level and from the command line into one set, leaving out only those allow rules that are still waiting for workspace trust, the approval a person gives to a folder through a dialog.

Within the merged set, a denial is final. A tool denied at one level cannot be allowed by any other. Passing `--allowedTools` does not undo a deny in managed settings, while `--disallowedTools` can tighten a session beyond what the administrator defined. This ordering covers settings files and command line arguments only. Whether a deny rule holds over a mod that you install is a separate question.

An administrator who wants to limit which permission rules from developers' settings apply sets `allowManagedPermissionRulesOnly`. The key is managed-only, so it can't be set from user or project settings.

Applications that embed Claude Code have their own route into the managed layer. Through the SDK's `managedSettings` option a host can supply additional managed policy, and that policy may include permission allow rules unless the administrator has set the `allowManaged*Only` locks.